**Applying an edit to the workshop agent**

Changing the agent in the Eval-Driven Agent Development workshop (GitHub repository anthropics/cwc-workshops) takes two steps. The YAML definition is first sent through the `ant` CLI, and the response comes back with a new version number. That number then replaces the old value of the `version` key in the YAML file, so that `version: 1` becomes `version: 2`, for example, while the `id` line stays the same. The first step uses the update command:

```
ant beta:agents update < ./resources/agent.yaml
```